**Q: On Claude Platform on AWS, Terraform warns about my telemetry destination and never notices when its workspace list changes. What permission is missing?**

A likely cause is a missing `ListAccountTelemetryDestinationWorkspaces` action. On Claude Platform on AWS, Terraform needs that action to read the workspace list of an `anthropic_beta_telemetry_destination`, the Anthropic Terraform provider's resource for an OpenTelemetry destination. The list is part of the resource's `workspaces` argument, which decides which workspaces the destination covers.

Without the action, Terraform warns and does not see changes to the list, which matches both of your symptoms. Normally a workspace added or removed outside Terraform shows in the plan, but Terraform cannot report such a change on a list it cannot read.